**I run an MCP subregistry and have my own ratings, download numbers and scan results. Where in a server's entry do those go?**

They go in the `_meta` field. A subregistry is a downstream service that consumes MCP Registry data and also implements the registry's OpenAPI spec, and that spec allows it to inject custom metadata into a server's `server.json` through `_meta`. The recommendation is to nest your data under a key that reflects your subregistry, as `"com.example.subregistry/custom"` does in this excerpt:

```json
"_meta": {
  "com.example.subregistry/custom": {
    "user_rating": 4.5,
    "download_count": 12345,
    "security_scan": {
      "last_scanned": "2025-10-23T12:00:00Z",
      "vulnerabilities_found": 0
    }
  }
}
```

`_meta` sits at the top level, beside fields such as `name`, `version` and `packages`. The fields inside the key are examples of custom data. The MCP Registry is currently in preview, so breaking changes may occur before general availability.